A tester posts a bug report in the engineering channel, and Marcus, a backend developer, usually copies the details elsewhere, fixes the problem and forgets to tell the thread what happened. Claude Tag, which is Claude working in a team's workspace threads, can carry the fix from that same conversation, provided an admin has connected the codebase to the channel. Marcus tags Claude in the bug thread and asks for a fix. Claude reads the code, writes the fix and opens a pull request under its own account, not under Marcus's. It reports each step back into the thread where the bug came up, so the tester can follow along. Fixing a bug is a bigger task, so Claude acknowledges the request right away and works in the background.